Two engineers maintain a trip-planning assistant built on Claude Opus 4.5, which retires on the Claude API on January 22, 2027. They see that Anthropic names two replacements, and each engineer has picked a different one in a separate branch.

The two options have an order. Claude Opus 5.6 (`claude-opus-5-6`) is the first choice for anyone leaving Claude Opus 4.5. Claude Opus 5.5 (`claude-opus-5-5`) is the fallback, meant for an organization that can't meet the data retention requirement attached to Claude Opus 5.6.

One question therefore settles the disagreement: can their organization meet the Claude Opus 5.6 data retention requirement? If it can, they merge the branch that uses `claude-opus-5-6`. If it can't, they ship the branch that uses `claude-opus-5-5`.